"Can we stop worrying about old keys now?" asks a developer of a birdsong-identification app, after the team limits Claude API calls to its own network.

Not quite. IP allowlisting (beta) controls where a key works, by accepting covered requests only from listed IP ranges. It says nothing about how long the key works, so an old key remains usable from an allowed address.

A Claude Platform organization has two ways to close that gap: set a short key expiration, or move to Workload Identity Federation, which replaces keys with short-lived tokens. Either is safer than allowlisting alone, and the allowlist also applies to federation tokens on the covered Claude API endpoints.

Claude Enterprise organizations differ on one point: an Enterprise Admin API key doesn't expire.